**We run a Python Agent SDK job overnight with nobody watching. When the API has capacity trouble for a while, the job uses up its retries and gives up. Can it just wait the outage out?**

Yes. Set `CLAUDE_CODE_RETRY_WATCHDOG=1`, which is meant for unattended runs that have to sit through longer outages. Claude Code then keeps retrying transient capacity errors. Pass it to the CLI subprocess through `ClaudeAgentOptions.env`:

```python
from claude_agent_sdk import ClaudeAgentOptions

options = ClaudeAgentOptions(env={"CLAUDE_CODE_RETRY_WATCHDOG": "1"})
```

On Claude Code v2.1.199 or later, the variable changes two more things. The cap of `15` on `CLAUDE_CODE_MAX_RETRIES`, the maximum number of API retries, no longer applies. The default retry count for other transient errors also becomes `300`, compared with the usual default of `10`.